**My MCP sign-in provider accepts exactly one port. I heard Claude Code 2.1.341 needs that set explicitly. Correct? Anything else in that release I should watch for with auto mode or connectors?**

Correct. Claude Code 2.1.341 changed how MCP sign-in picks its local port, so if your provider accepts only one port, set it with `--callback-port`.

Auto mode changed as well: it now tells Claude to stop only the programs it started, unless you ask it to stop another one. And for claude.ai connectors that your organization limits, any tool without a setting of its own asks before every use.